**Q: I assumed every Claude business plan came with an invite link already switched on. A friend's company has one, but ours doesn't. Why the difference?**

That assumption holds for only one plan type. The default state of the invite link, which lets teammates join a Claude organization without an individual email invitation, depends on your setup:

- **Team plan:** new organizations have invite links enabled by default.
- **Enterprise plan without SSO (single sign-on):** invite links start out disabled, and an Admin, Owner, or Primary Owner has to enable them.
- **Organizations that use SSO:** invite links are not available at all.

If your company is on Enterprise without SSO, the link can be turned on in Organization settings. If it uses SSO, there is no link to enable.